To bound worst-case spending on Claude Platform, match the control to the scope. Stopping one Managed Agents session at a dollar amount calls for a session budget. Capping a whole workspace calls for a workspace spend limit, with an exception: in the Default Workspace some usage, such as Managed Agents sessions, can escape it, and the organization's spend limit is what covers that. These backstops contain losses; they do not make tasks cheaper.